A user setting up Tribe AI's Brand Voice plugin in Claude Cowork has to connect at least one platform, and one choice reaches further than a single service. It federates across whichever of Google Drive, SharePoint, OneDrive, Slack and Jira are connected, which is why the plugin's README recommends it, and it also holds the finished brand guidelines. That choice is the Notion MCP connector, the backbone of the plugin's brand discovery.